The single-container agent architecture is a common choice in which the agent harness runs inside the same container as the filesystem it works on. Anthropic's Applied AI team traces several production hurdles to it. The container has to spin up, paying a startup cost, before Claude can think. The agent and its code execution live right next to the credentials. When the container dies, the run dies with it.